**My agent sends the same strict tool to the Claude API all day, every day. When does the cache clock for that schema actually start?**

It is counted from the schema's last use. When a tool has `strict: true`, the Claude API compiles its `input_schema` into a grammar, using the same pipeline as structured outputs, and caches the tool schema temporarily. The window is up to 24 hours since the schema was last used.

For an agent like yours, the reference point is the most recent request that used the schema. If the first request came Monday morning and the latest came Wednesday at noon, the window of up to 24 hours is measured from Wednesday at noon.